# Decision guide: which MCP group owns your agent question?

Questions about agents over the Model Context Protocol (MCP) often touch several community groups. The Agents Interest Group (Agents IG) exists to make interactions with agent-backed systems interoperable over MCP, but its charter assigns several neighboring topics elsewhere. WG below stands for Working Group.

| Your question is about | Where it belongs |
| - | - |
| How an agent-backed system behaves at an MCP interoperability boundary | Agents IG |
| Transport wire formats or session mechanics | Transports WG |
| Tasks, general event delivery, or callback mechanisms | Tasks and Events WG |
| Proactive task-status or completion notifications | Tasks and Events WG |
| A general-purpose agent framework or runtime, including its planning, memory, model selection, or orchestration | Outside the Agents IG's scope |

**Transport topics.** The Agents IG lists the Transports WG as a related group because task polling, multi-round-trip requests, stateless operation, and request association all depend on transport and message-flow semantics. The wire formats and session mechanics themselves remain with the Transports WG.

**Task and event topics.** An agent use case that reveals a need around Tasks or notifications still matters to the Agents IG, which supplies use cases and requirements to the Tasks and Events WG as input. Ownership stays with that working group.

**Framework topics.** The Agents IG neither builds nor standardizes general-purpose agent frameworks and runtimes, and it leaves host and server implementation internals alone.

**Mixed topics.** When an agent use case under evaluation raises questions of tasks, transport, events, skills, authorization, metadata, or external interoperability, the Agents IG coordinates with the relevant groups. It also documents agent-backed use cases, its findings, and any recommendations it produces.